Send Email to Specific Recipient is the first common pattern in the action-creator skill of Anthropic's email-agent demo, in the claude-agent-sdk-demos repository. An action, run by one click in chat, composes its body from a template string filled with the action's parameters, sends it with `context.sendEmail({ to, subject, body })`, and returns the result. The skill's example is an overdue invoice reminder:

```typescript
const body = `Hi ${recipientName},
Your invoice ${invoiceNumber} for ${amount} is ${daysPastDue} days past due...`;

await context.sendEmail({
  to: "accounts.payable@acmecorp.com",
  subject: `Payment Reminder: Invoice ${invoiceNumber}`,
  body
});
```